Mariam has inherited a half-built Zoom integration, and every call she adds raises the same question: which permission must the app request for this endpoint? The Zoom plugin in Anthropic's knowledge-work-plugins GitHub repository, under `partner-built/zoom-plugin`, carries a lookup table for that. Its OAuth skill includes a reference file, `granular-scopes.md`, at `partner-built/zoom-plugin/skills/oauth/references/granular-scopes.md`.

The file is sourced from Zoom's developer docs at developers.zoom.us/docs/integrations/oauth-scopes-granular/. It maps Zoom API endpoints to their granular OAuth scopes, the named permission strings tied to each endpoint. Tables are grouped by product, among them Zoom Calendar, Zoom Clips and Zoom Commerce. Mariam finds the product heading, locates the endpoint's row and reads the scope beside it. Listing calendar events, for example, appears with `calendar:read:list_events` and `calendar:read:list_events:admin`.